A valid structured-output request to Claude Opus 5.6 or Claude Sonnet 5.6 can still end in an error when the output never fits the JSON schema. That takes the form of a 400, or a streamed `error` event, on Amazon Bedrock. It also happens on a message thread, where a stream that has delivered a portion of the tool call closes with the same event. Drop whatever output arrived and route the case to the handling used for its HTTP 200 equivalent, `stop_reason: "schema_enforcement_failed"`.